**Switching to a stricter mode won't stop a ping that skips network policies**

On some Kubernetes network plugins, kube-router in k3s among them, pings aren't subject to network policies. There, code in a self-hosted Claude Managed Agents sandbox can place data in a ping and send it anywhere, under `closed`, `gateway` or `publicInternet` alike. To learn whether your cluster is affected, run the ping check between two sandbox pods where no session has run a command:

```bash
kubectl -n cma exec <first-pod-name> -c worker -- ping -c 2 -W 2 <second-pod-address>
```

Accept only `100% packet loss` as evidence of blocking; treat other errors as inconclusive.